Seats in a new US K-12 school or district organization open, and the free plan takes effect automatically, once the district's email domain has been verified. To get there, the admin enters the domain, copies the TXT record displayed on the page into the domain's DNS, and selects Verify. This is the domain verification step of setting up a Claude for Teachers organization.